**`org_external_key_created`**

`org_external_key_created` is an activity type in the Claude Compliance API feed at `GET /v1/compliance/activities`. It is returned as an `OrgExternalKeyCreated` object and records that a CMEK external key config was created. The `external_key_id` field is a string that holds the tagged ID of the created config. A `provider` field on the same object names the KMS provider backing the key: `"aws"`, `"azure"`, `"gcp"` or `"unspecified"`.